Less time repairing slide layouts, and a more cohesive story drawn from discovery notes, an RFP and earlier proposals, both come from letting Claude plan the deck more thoroughly. Presentations that carry data visualizations or complex information show a visible difference in polish when Claude thinks harder about hierarchy and structure. The setting that gives Claude this planning time is a higher effort level, chosen in the model menu.